Building the Retrieval Augmented Generation (RAG) system in Anthropic's Claude Cookbook guide of July 2, 2024 involves three kinds of work in Python, each matched to a library or group of libraries. Manipulating and visualizing data falls to `pandas`, `numpy`, `matplotlib` and `scikit-learn`. Producing high-quality embeddings is the role of `voyageai`. Communicating with Claude goes through the `anthropic` library.